**Q: New to this API. What goes in the curly braces in the URL for listing federation rule workspaces? A workspace ID, an org ID?**

Neither. The Claude API's List Federation Rule Workspaces endpoint has a single path parameter, `federation_rule_id`, a string holding the ID of the federation rule you want to inspect:

```
GET /v1/organizations/federation_rules/{federation_rule_id}/workspaces
```

You supply the rule, and the response tells you the workspaces where it is explicitly enabled, so workspace IDs are output here and not input. Authenticate with an OAuth access token that has the `org:admin` scope; the endpoint does not accept Admin API keys.